An analyst building a cost dashboard for a customer-support platform hard-coded one rule: reused prompt text costs a tenth of normal input. The platform calls several Claude models, and some estimates come out too high.

The price of a prompt caching read differs by model, so a single percentage will not work. As a share of the base input price:

| Cache read rate | Models |
|---|---|
| 2.5% | Claude Fable 5.2, Claude Mythos 5.2, Claude Fable 5.1, Claude Mythos 5.1 |
| 5% | Claude Opus 5.6, Claude Opus 5.5, Claude Sonnet 5.6, Claude Sonnet 5.5 |
| 10% | The default for other models |

Claude Sonnet 5.5 shows the effect: 5% of its $2 input price gives $0.10 per million tokens, half of what the 10% rule predicts. The dashboard should store the rate per model and look it up for each request.